A prompt-cache probe, the scratch script that sends one representative Claude API request twice to test caching, prints four usage meters: `input_tokens`, `cache_creation_input_tokens`, `cache_read_input_tokens` and `output_tokens`. It prints the complete set for the first request and again for the second, so its output holds eight values. The two sets can be read side by side to see whether the repeat was served from the cache.